**Syntax of the `cache_control` marker**

The `cache_control` field, which tells Claude API prompt caching where the cached text ends, takes an object with a `type` key:

```python
"cache_control": {"type": "ephemeral"}
```

`ephemeral` is the only cache type. The `type` field is still required, so it has to be written out every time the marker is used. The marker is added to the last block of the request that should be cached.